**Our network diagram shows the Claude Enterprise MCP tunnel stack as one box with one arrow out. Is that accurate enough?**

Split it into three, because three named components each have their own outbound destination:

- `tunnel-client`, the tunnel client, reaches Anthropic's relay hostnames, `elm.relay.anthropic.com` and `maple.relay.anthropic.com`.
- `setup`, the setup component, reaches `api.anthropic.com`.
- `mcp-proxy`, the stack's proxy, reaches your MCP servers.

Add DNS as a dependency, since the stack needs it too. Leave out any arrow that implies an inbound firewall rule, because the stack requires none. Installs, upgrades and cosign verification make further outbound connections that come from tooling such as Helm and Docker instead of these three components.